**Question from a developer debugging a gateway:** Our gateway reads `X-Api-Key`, which a Claude Tag `bearer` credential supplies. Claude also sets `Authorization` for the backend behind it, yet the backend never sees it. Is the gateway dropping it?

**Answer:** Claude Tag removes it before the gateway is involved. Once Claude's request matches a Bundle credential of type `bearer`, `basic`, `gcp_service_account_key` or `oauth2_jwt_bearer`, any `Authorization` header that Claude sent is taken off. It makes no difference that your credential puts its secret in `X-Api-Key` instead. If the backend needs `Authorization`, supply it from the credential: a `bearer` credential's `headers` list can hold both names, each with its own value. You manage these credentials through the Claude Tag API, a beta for Claude Enterprise organizations only.